**Q: When I hit Ctrl+G in Claude Code to edit, I'd like to see what Claude just said. Someone mentioned a setting, so I was going to drop it into `~/.claude/settings.json`. Right?**

The setting is real, but that's the wrong file. `externalEditorContext` shows Claude's last response as comments when you press Ctrl+G to edit. It belongs to the short group of global config keys that Claude Code keeps in `~/.claude.json` instead of a settings.json file.

The two paths look alike, so compare them closely: `~/.claude.json` is the global config file where `externalEditorContext` goes, while `~/.claude/settings.json` is the user settings file.